**Q: I heard that self-hosting gets you zero data retention for agent workflows. True?**

Only under a narrower condition than that. Dynamic workflows, the beta Claude Managed Agents feature that lets an agent write a program to run many agents and merge their output, are not eligible for zero data retention (ZDR). One exception is stated, and it has two parts: the Managed Agents setup is self-hosted, and it falls under Legacy ZDR. Self-hosting alone isn't what the exception describes. Outside that case, treat dynamic workflows as not covered by ZDR. Keep in mind too that Managed Agents sessions are stateful resources, and their transcripts persist until you delete them.